**A sample role with full administrative access**

"Full administrative access to organization settings and members" is the description given to the sample role in a 200 response from the Claude Compliance API's List Compliance Roles endpoint. That text fills the role's `description` field. The same object has the `id` `rbac_role_01SGBg3kEnZrdsVR2QmyJbvD`, and its `name` field holds "Organization Admin". The example illustrates what `GET /v1/compliance/organizations/{org_uuid}/roles` returns for one role.